Claude Science no longer ships as a separate program. The standalone Claude Science desktop app has closed, and Claude Science is now turned on inside Claude, where it adds plugins and interactive viewers for analyzing data in a chat. People who used the app before it closed can add their work to Claude at claude.ai/move-claude-science.